A nonprofit food bank set up Claude in its volunteer-scheduling Slack channel some time ago, and a developer has just imported that channel into Terraform. She never wrote any safeguard into the block and wonders whether the channel is exposed. She also worries that a safeguard would trap it in Terraform for good.

Neither concern holds for Claude Tag (beta, Claude Enterprise organizations only). The `deletion_protection` argument of `anthropic_beta_claude_tag_slack_channel` is on by default, and that default covers imported channels too. While it is `true`, plans fail for `terraform destroy`, for deleting the resource block, and for changing the `slack` argument.

Protection doesn't stop a `removed` block or `terraform state rm`. Those are the ways to stop managing a channel while keeping it in Claude Tag, so she can use either one later without first setting `deletion_protection = false`.